Ahead of a meeting with his business partner, Sven, who co-owns a yoga studio, wants to report how last month went: how much came in, whether any payments failed or were refunded, and how the memberships are holding up. The studio takes payments through GoHighLevel.

The review-payments skill answers these questions. It belongs to Invoices & Payments for GoHighLevel, the MakeBox plugin in the Claude plugin marketplace. The skill shows the money that came in through GoHighLevel in a period, together with refunds, failed payments and the biggest customers, and it shows the state of subscriptions. It is meant for questions such as how much did we get or collect. Sven can ask Claude how much the studio collected last month and get the income, refunds, failed payments, biggest customers and subscription state for his meeting.